Gareth, a podcast producer, needs to fix a typo in an episode outline, turn a paragraph into a heading, and recover a line he removed by mistake. The Notion API handles these differently, according to the notion-api skill in the claude-tag-plugins repository. `PATCH /blocks/{id}` updates a block's content:

```
PATCH /blocks/{id}
{<type>: {...}, archived?}
```

That fixes the typo, but it cannot change a block's `type`, so it will not turn the paragraph into a heading. The removed line is recoverable. `DELETE /blocks/{id}` archives a block, which is a soft delete, and Gareth restores it by patching the same block:

```
PATCH /blocks/{id}
{"archived": false}
```